A day or more can pass between accepting a private offer for Claude Platform on AWS and seeing a certain card in the Claude Console, so its absence at first isn't necessarily a fault. Besides the active offer, using it takes the Admin role and an organization that isn't under Zero Data Retention (ZDR). Contacting the Anthropic sales team or account representative is the next step if those conditions aren't met or the wait doesn't end. The card is labeled **HIPAA compliance**, and it relates to enabling HIPAA readiness, which can't be reversed.